**Q: We run Claude Code through Amazon Bedrock, and we'd be happy to let Anthropic learn from our usage. I heard there's a partner program for this. How do we sign up?**

You're thinking of the Development Partner Program, but it isn't open to your setup. The program is available only for Anthropic's first-party API, and not for users of Amazon Bedrock or Google Cloud's Agent Platform.

For organizations on the first-party API, joining is an explicit opt-in, which an organization admin can make on behalf of the organization. Once opted in, Anthropic may use the materials provided to train its models. Without a choice of that kind, Anthropic does not train generative models on code or prompts sent to Claude Code under commercial terms.